While debugging a recruiting assistant, a developer filters AWS CloudTrail for Management events. He finds the calls that changed stored logins and notification endpoints, but nothing about the agent's conversations or remembered notes.

Claude Platform on AWS assigns each API route one CloudTrail event type, and Claude Managed Agents resources fall on both sides:

| Routes | Event type |
| --- | --- |
| `/v1/vaults` and below, including credentials | Management |
| `/v1/webhooks` and below | Management |
| `/v1/sessions` and below | Data |
| `/v1/environments` and below | Data |
| `/v1/memory_stores` and below | Data |

The type follows the resource, for reads and writes alike. `GET /v1/vaults/{id}/credentials` is a Management event, while `DELETE /v1/memory_stores/{id}` is a Data event. To trace session, environment or memory store calls, he has to look at Data events.